**Deciding how often Claude should ask first**

Greta freelances on two projects. On a client's billing code she wants to approve every step, while on her own hobby game the approvals just slow her down. She has been typing "ask me first" or "go ahead" into each message.

The permission mode in Claude Code Desktop, the Code tab of the Claude desktop app, sets how much Claude can do without asking for approval. It appears in the row under the prompt box. The modes include:

- **Auto**: a classifier reviews actions in the background and blocks risky ones instead of asking.
- **Manual**: Claude asks before editing files or running commands.
- **Accept edits**: Claude auto-accepts file edits.
- **Plan**: Claude proposes an approach before starting.

Manual suits the billing code, and Accept edits or Auto suits the game. The Code tab needs a Pro, Max, Ultra, Team, or Enterprise subscription.